The Zoom plugin's SDK Upgrade Workflow sets a minimum validation set for each hop, meaning each planned jump between Zoom SDK versions:

- SDK init/auth
- Join/start/session entry flow
- Core media flows (audio/video/share), if applicable
- Critical product-specific features used by the customer
- Cleanup/leave/disconnect behavior

The workflow adds a warning: "Do not skip to next hop if the current hop is unstable."